An SDK contributor wants to read the actual proposal for describing Model Context Protocol (MCP) servers to clients, and to know whether reference code was planned.

The proposal is SEP-2127, titled "MCP Server Cards", at https://github.com/modelcontextprotocol/modelcontextprotocol/pull/2127. It is pull request 2127 in the `modelcontextprotocol/modelcontextprotocol` repository, and its champion is @dsp-ant. In the MCP Server Card Working Group charter dated 2026-03-26, it was listed with Draft status and a target date of end of March. That charter also listed a second work item, a reference implementation in Tier-1 SDKs, targeted for end of April. No status was given for that item, and its champion was still to be determined (TBD). The contributor can start with the pull request.